In kindergarten through second grade, a below-level reader may have a gap in phonics or decoding, and that possibility deserves particular attention when the child is getting Tier 2 support. Scaffolds aimed at comprehension can still be used alongside other help, provided nobody regards them as addressing the root cause. This K–2 guidance belongs to rule R3.5, the foundational literacy prerequisite check, in the ELA (English language arts) reference of Anthropic's `k12-lesson-differentiation` skill.